Marisol is building a chat transcript view on the TypeScript Agent SDK (`@anthropic-ai/claude-agent-sdk`). When the stream hands back user turns, she compares their text against what she sent to guess which ones are echoes, and the guess fails whenever someone types "yes" twice.

The SDK marks these messages for her. A replayed user message has the type `SDKUserMessageReplay`, with `type: "user"` and `isReplay: true`. Its `uuid` and `session_id` are required, whereas both are optional on an ordinary `SDKUserMessage`, so she can key each row on `uuid`.

```typescript
type SDKUserMessageReplay = {
  type: "user";
  uuid: UUID;
  session_id: string;
  message: MessageParam;
  parent_tool_use_id: string | null;
  isSynthetic?: boolean;
  client_composed?: true;
  tool_use_result?: unknown;
  origin?: SDKMessageOrigin;
  isReplay: true;
};
```

The content sits in `message`, and `parent_tool_use_id` is a string or null. To receive replays of user turns, Marisol sets the `extraArgs` option to `{ "replay-user-messages": null }`.